When Claude reads a file with Read, changes one with Edit or Write, or goes online with WebFetch or WebSearch in Claude Code, your permission rules govern the action and no sandbox applies. Git commands that Claude Code itself runs for features like worktrees, and apps driven through computer use, also operate without a sandbox. The operating system's limits reach shell commands issued through the Bash, PowerShell, and Monitor tools and the programs they launch, which is the scope of Bash sandboxing.